A freelance data engineer named Tomasz notices that some turns in his long Claude Code sessions miss the prompt cache, and he can't tell why. He has started jotting down what he did before each miss: went to lunch, changed a setting, swapped tools.

He can drop the notebook. On September 3, 2026, Claude Code 2.1.260 added a likely cause for prompt-cache misses. The examples given were that the tool definitions changed, that the system prompt changed, or that the session sat idle past the TTL, the cache's time to live.

The cause was added in two places. Tomasz can run `/cost` in the session and read it there, or use the `prompt_cache` field of the status line. Claude Code reports it as a likely cause, so he should treat it as a strong lead and not a certainty.